Users of a support assistant built on the Claude API experience one thing: how long their task takes from start to completion. That completed task is the unit for judging latency. To find which part of the wait is responsible, a developer asks when the response began, when something usable appeared, when it ended and how quickly tokens flowed in between. Those questions correspond to time to first token (TTFT), time to first visible output, time to finish (TTLT) and output speed in tokens per second (OTPS).